**Order of a code execution response**

A code execution response in the Messages API places Claude's answer after the commands that Claude ran. Code execution is the tool that lets Claude run Python in a container on Anthropic's side. In a demo recorded in September 2026 on Claude Sonnet 5 (`claude-sonnet-5`), using data from the fictional consultancy Meridian, the commands came first. The answer followed: Station 7 went over its design capacity of 600 L/s twice, in April and May 2025. Results may differ on newer models.